A language-tutoring service written in Ruby streams Claude's explanations to students, and its owner wants to log how many tokens each answer took. The developer has been guessing from the character count of the displayed text, which gives only an estimate.

With the Claude API Ruby SDK, the final token usage of a streamed response is available on the accumulated message, the complete message that the SDK assembles from the stream. Calling `stream.accumulated_message` waits until the stream ends, and the returned message carries a `usage` object with `output_tokens`.

```ruby
stream = client.messages.stream(
  model: :"claude-opus-5-6",
  max_tokens: 64000,
  messages: [{ role: "user", content: "Explain the Spanish subjunctive" }]
)

stream.text.each { |text| print(text) }

message = stream.accumulated_message
puts message.usage.output_tokens
```

Students still see the explanation arrive live through `stream.text`, and the log gets the final output token figure from `message.usage.output_tokens` afterwards.